**Keeping part of a company's data fully apart in Claude Enterprise**

If some of a company's data has to be completely isolated from everything else, no deletion schedule will achieve that in Claude Enterprise. A retention window only decides when content is removed. The requirement should be routed away from the retention discussion and back to the structural decision where it belongs, which is the separate-organization question: whether that part of the company needs an organization of its own.